**Can my gateway tell which user is behind an agent's tool call on self-hosted Claude Managed Agents, and can I log that as "approved by" that user?**

You can often learn who, but not that they approved it. When the server uses single sign-on, the agent identity token sent with a tool call can also name the caller that created the session, using the `actor_sub` and `actor_iss` claims.

An "approved by" label would be wrong. The model chooses each tool call, so the presence of `actor_sub` doesn't mean that the caller agreed to this one. A label like "session created by" matches what the claim says. Some tokens can lack `actor_sub` altogether, such as those for tool listings or subagent calls, so don't count on it being present.